After reorganizing a repository, the maintainer of a museum audio-guide app needs to know which other files her weekly research run refers to, so that none gets left behind in the move.

For the Field monitor quickstart in Claude Managed Agents, three lines of the deployment file answer this:

```yaml
agent: "./agent.md"
environment_id: "./environment.yaml"
vault_ids: []
```

`agent` points at the agent definition, the Markdown file `./agent.md` that holds the model settings, tools and prompt. `environment_id` points at the environment, and despite the `_id` ending, its value in this quickstart is the relative path `"./environment.yaml"`. `vault_ids` is an empty list, since the Field monitor deployment lists no vaults. She keeps `agent.md` and `environment.yaml` at the paths these lines name, or updates the lines to match her new layout.